**`tags.claude_apps[cost_code]` responses and the extra row**

Grouping by `tags.claude_apps[cost_code]` produces one Usage and Cost Analytics API row for each tag value that has usage or cost. One more row collects the usage that has no value. Careful tagging doesn't guarantee that nothing lands there, because some cost has no tag value even for a member who tags all of their work. The report is a beta feature for eligible Claude Enterprise organizations.